# Decision guide: four Claude Code variables that stop feature-flag fetching

Some Claude Code features are switched on by feature flags that Claude Code fetches from Anthropic. Four environment variables make a session skip that fetch when they are set to a value that turns fetching off: `CLAUDE_CODE_DISABLE_FEATURE_FLAGS`, `DISABLE_TELEMETRY`, `DO_NOT_TRACK`, and `CLAUDE_CODE_DISABLE_NONESSENTIAL_TRAFFIC`. Flag-gated features then become unavailable, but a few have exceptions that depend on which variable you chose.

**If you need Remote Control,** avoid `CLAUDE_CODE_DISABLE_NONESSENTIAL_TRAFFIC` and `CLAUDE_CODE_DISABLE_FEATURE_FLAGS`, because it can't be used with either one set. For `DISABLE_TELEMETRY` and `DO_NOT_TRACK`, Remote Control's own requirements decide. Messaging follows from this: with fetching off and Remote Control unavailable, you can't message sessions beyond this machine. Sessions on the same machine can still message each other.

**If you need your claude.ai skills and plugins in the terminal,** automatic sync survives only when `DISABLE_TELEMETRY` or `DO_NOT_TRACK` alone turned fetching off, on v2.1.341 or later. The other sync requirements continue to apply.

**If you publish a design system as an artifact with `/design-sync`,** you need v2.1.334 or later and fetching turned off by `DISABLE_TELEMETRY`, `DO_NOT_TRACK`, or `CLAUDE_CODE_DISABLE_FEATURE_FLAGS`. Check the remaining `/design-sync` requirements too. `CLAUDE_CODE_DISABLE_NONESSENTIAL_TRAFFIC` is not among the exceptions.

**Whichever of the four turns fetching off,** Claude can't read another organization's public artifact. You also lose two views of plugin permissions: the permissions shown in `claude plugin details`, and the warning displayed when you install or enable a plugin.